Before building an internal spreadsheet of her university lab's access groups, research administrator Hana needs to know which columns she can fill from the lab's Terraform setup.

The `anthropic_rbac_groups` data source in the Anthropic Terraform provider (public beta) returns a list called `items`, with one entry per RBAC Group. Every entry carries six read-only attributes:

- `id`, the ID of the group
- `name`, its name
- `role_ids`, the RBAC Role IDs attached to it
- `source_type`, how it was created
- `created_at`, when it was created
- `updated_at`, when it was last updated

Five of these are strings, and `role_ids` is a list of strings. Since all six are read-only, Hana can read them into her spreadsheet but cannot set them through this data source.